**Q: My subscription charge looks wrong. I use Claude Code every day, so I was going to run `/doctor` or send `/feedback`. Is that the right way to get it sorted?**

No. For account, billing, or subscription problems, contact Anthropic support instead of following the Claude Code troubleshooting steps. `/doctor` is a setup checkup and `/feedback` reports problems from within Claude Code, but a billing question belongs with support.

The "How to get support" article at https://support.claude.com/en/articles/9015913-how-to-get-support gives the steps for making contact. It also says who can reach a human agent on each plan, so check it to see what applies to yours.